**We run our Claude Enterprise MCP tunnel on Docker Compose across three hosts. I switched the first host to the CA setup added. I can just run setup on the other two, correct?**

Don't. Copy the new certificate to each added host instead; every one of them needs it. An added host uses its first host's certificate authority (CA), and setup belongs only on the first host. Running it on an added host can put a second CA on the tunnel and replace that host's certificate. Finish the copy on both extra hosts before you test the tunnel with a tool call, since the test waits until each added host has the new server certificate. Research preview tunnels need release 3.0.0 or later for these steps.